**Q: How do I remove a skill through the Claude API?**

Send an HTTP `DELETE` request to `/v1/skills/{skill_id}`, replacing `{skill_id}` with the identifier of the skill you want gone. This is the Delete Skill endpoint, which is listed among the beta endpoints of the Claude API reference. On Anthropic's own API host, the full address is `https://api.anthropic.com/v1/skills/` followed by the skill's ID. The method is `DELETE`, and the skill is named in the URL path. When the deletion succeeds, the API answers with status 200 and an object whose `type` is `skill_deleted`.